A caseworker at a housing nonprofit, Devon, wants help turning a week of rough case notes into tidy summaries, and the notes are full of client names. He can't tell whether he's allowed to paste them in. Client-identifying information such as names and case notes can go into a nonprofit's Claude Team or Enterprise account within its AI use policy, but the policy template in Claude Academy's nonprofit tutorial makes it an "ask-first" item. Ask-first covers work that is legitimate but higher-stakes. If his organization follows the template, Devon brings the use case to the policy owner before starting, they agree on guardrails together, and the decision is written down. Any health, disability or immigration-status details in the notes stay out unless the organization has the HIPAA-ready version of Claude, which is Enterprise only.